A staffing agency's developer sketches a session browser with "previous" and "next" buttons, oldest conversations on top and 1,000 rows per screen. The Compliance API's local session list for Claude Enterprise changes all three choices.

Order is newest first by `created_at`, and ties fall in a fixed server-side order. Each response holds at most `limit` results, 100 by default and 500 at maximum. Paging runs forward only, so a "previous" button depends on pages the app has kept. To advance, send the response's `next_page` value as the `page` query parameter, and finish when `next_page` is `null`; no `has_more` field exists.

```bash
curl --fail-with-body -sS -G \
  "https://api.anthropic.com/v1/compliance/apps/sessions/local" \
  -H "x-api-key: $ANTHROPIC_COMPLIANCE_ACCESS_KEY" \
  -H "anthropic-version: 2026-10-21" \
  --data-urlencode "limit=500" \
  --data-urlencode "page=page_AAEfQx7mPdLkq9Rt2VwHbZk"
```